Down the hall from the software team, an in-house lawyer watches developers hand tedious jobs to an AI agent in a terminal and wonders whether anything similar exists for someone who never writes code. The developers' tool is Claude Code, which put an agent in the command line in 2025. Claude Cowork is the counterpart for the lawyer. According to Anthropic's article of April 29, 2026, Claude Cowork brings that same capability to the desktop for everyone else at a company. Anthropic names analysts, lawyers, account executives and marketers, "and more." The capability in question is delegation: passing time-intensive workflows to an agent instead of asking a chat window one question and receiving one answer. The lawyer would use it from the desktop rather than from the command line that developers use.